External counterparty addresses that nobody has named yet, with the organization's own wallets excluded, are what the "Unidentified Addresses" tab under Accounts shows in the TRES Finance UI. The `tres-export-3rd-party-contacts` skill of the TRES Finance plugin for Claude Code gets that same list programmatically. It uses the GraphQL query behind the tab, `accountTxsSummary`, with the argument `identificationState` set to `"UNIDENTIFIED"`.